Ibrahim's nightly job syncs Claude Tag network rules, and some nights it logs nothing more than "400". He has started guessing at causes from the status number alone.

The response body carries more. Update Bundle Domain, the beta Claude API endpoint for changing a Bundle Domain (a Bundle's network rule), puts its specific code in `error.details.error_code`. Logging that value separates the seven codes that share HTTP status 400:

- `bundle_attachment_not_supported`
- `bundle_on_call`
- `cmek_not_ruled_out`
- `cmek_operation_unsupported`
- `credential_host_restricted`
- `domain_limit_exceeded`
- `domain_read_only`

Ibrahim updates the job to record both the HTTP status and `error.details.error_code` for every failed call. He also keeps a fallback branch, because this endpoint, like any method of the API, can return the general HTTP errors in addition to its own listed codes.